**A model router that sends `tool_removal` blocks**

A router that spreads conversations across Claude models has to know which ones accept `tool_addition` and `tool_removal` blocks, the system-message blocks that add or remove tools between turns. In the Sonnet line, Claude Sonnet 5.5 and 5.6 qualify, while Claude Sonnet 5 does not. Claude Haiku 5.5 qualifies. So do Claude Opus 4.8, 5, 5.5 and 5.6, Claude Fable 5, 5.1 and 5.2, and Claude Mythos 5, 5.1 and 5.2. That is the model coverage of the Claude API beta called mid-conversation tool changes.